**Announcing a tab that the inventory doesn't list**

Reporting that a tab opened while leaving it out of the tab list is a contradiction that the Claude API answers with `invalid_request_error`. This `browser_state` block for the browser use tool (`browser_toolset_20260801`) is invalid because `tab-2` is absent from `tabs`:

```json
{
  "type": "browser_state",
  "tabs": [
    { "tab_id": "tab-1", "title": "Documentation", "url": "https://example.com/docs", "active": true }
  ],
  "state_changes": [{ "type": "tab_opened", "tab_id": "tab-2" }]
}
```

Repeated IDs, oversized fields, and a non-empty list with zero or several `active: true` entries fail too.